**Q: I'm the owner of our Claude Team plan and memory is enabled. That means Claude can now remember things like someone's health or religious beliefs too, right?**

No. On Claude Team and Enterprise plans, memory and sensitive topics in memory are two separate organization controls. Sensitive topics are personal subjects such as health, race, ethnicity, religious beliefs, politics and gender identity, which Claude doesn't store by default. Enabling memory for the organization leaves sensitive topics untouched.

Allowing sensitive topics for the organization isn't enough on its own either. Nothing in those categories is saved for a person until that person opts in themselves, by turning on **Include sensitive topics in memory** in Settings > Your Claude (Settings > Memory in the older Settings layout).